A chart, not a paragraph, is how a trend gets presented when @Claude does oncall work in Slack. Both the live status update from `incident-sitrep` and the after-incident write-up from `incident-postmortem` carry a single chart. Choosing charts over prose for trends holds everywhere in claude-tag-oncall, the oncall plugin in Anthropic's claude-tag-plugins GitHub repository.